**A sandboxed command in Claude Code reached a host that isn't in our Allowed egress hosts list. How?**

Look at the managed settings on the developer's computer. While a developer is signed in to your Enterprise Admin Console organization, **Allowed egress hosts** isn't the only thing that grants network access to sandboxed commands. They can also reach hosts listed in the computer's `sandbox.network.allowedDomains` and hosts named in the computer's `WebFetch(domain:…)` allow rules.

If one of those hosts should be off limits, add it to `sandbox.network.deniedDomains` in your console JSON, which blocks it. That setting applies together with the computer's own `sandbox.network.deniedDomains` list.